Priya, a platform engineer, has a long access token for a hosted tool server her company uses. The service offers no browser login, only that fixed string, and she isn't sure where Claude Code expects her to put it.

Some MCP (Model Context Protocol) servers authenticate with a static token in place of OAuth. For these, Claude Code takes the token at the moment the server is added, through the `--header` option of `claude mcp add`. Priya runs this in her terminal, filling in her own server name, URL and token:

```bash
claude mcp add --transport http <name> <url> --header "Authorization: Bearer <token>"
```

This differs from OAuth services such as Sentry, Linear and Notion, where the add command carries only the URL and the sign-in is finished afterward in a browser. With a static token, the credential is part of the add step.